# Winner strengths and loser weaknesses in the skill-creator Post-hoc Analyzer

After a blind comparison picks a winner between two skills, the skill-creator plugin's Post-hoc Analyzer agent examines each side separately. Step 5 determines what made the winner better, and step 6 determines what held the loser back. The two sets of questions run in parallel.

| Theme | Winner strengths (step 5) | Loser weaknesses (step 6) |
|---|---|---|
| Instructions | Clearer instructions that led to better behavior | Ambiguous instructions that led to suboptimal choices |
| Scripts and tools | Better scripts or tools that produced better output | Missing tools or scripts that forced workarounds |
| Edge cases | More comprehensive examples that guided edge cases | Gaps in edge case coverage |
| Errors | Better error handling guidance | Poor error handling that caused failures |

When naming strengths, the analyzer is told to be specific and to quote from skills and transcripts where relevant.

Earlier, in step 2, the agent is instructed to read the SKILL.md and key referenced files of both the winner and the loser and to identify structural differences. It looks at how clear and specific the instructions are, how scripts and tools are used, how much the examples cover, and how edge cases are handled.

Step 7 is not symmetrical. Improvement suggestions are written for the losing skill, and they cover specific instruction changes, tools or scripts to add or modify, examples to include, and edge cases to address. The analyzer ranks them by impact and concentrates on changes that would have changed the outcome.